A strategy director needs one report that draws on sales figures in the company's warehouse, internal documents and public web material. Gathering it by hand would take her team days.

Dust's Deep Research agents handle this pattern. Orchestrated by Claude, they coordinate sub-agents, which are helper agents given delegated parts of the work, across data warehouses, the web and internal sources. A run lasts ten minutes or more and produces a single synthesized report. Anthropic's Dust case study says that greater agent autonomy opened up complex workflows like this that were not practical before; it does not name the Claude version. The longer runtime came with a trade-off: higher token consumption, which Dust then offset by optimizing prompt caching.